**Q: I saw something called LetsBot listed in the Claude marketplace. What is it, exactly?**

LetsBot is a WhatsApp Business management platform. In the Claude marketplace it appears as a connector, meaning an integration that gives Claude tools for working with the data in your LetsBot account. Its listing carries the tagline "Manage your Letsbot conversations and get smart reports" and has an "Add to Claude" button. The tagline names two jobs: handling your LetsBot conversations through Claude, and getting reports produced from your LetsBot data.